**Available versus connected: how the Commercial Counsel plugin checks its integrations**

The Commercial Counsel plugin (`commercial-legal`, in Anthropic's GitHub repository anthropics/claude-for-legal) begins with a setup skill called cold-start-interview. Early in that interview the skill has Claude look at four kinds of integration: CLM (contract lifecycle management) systems such as Ironclad and Agiloft, e-signature tools such as DocuSign, document storage (Google Drive, SharePoint, Box), and Slack. A user does not need all of them, because core features work with file access alone. When a connector is missing, the features that depend on it fall back to a manual alternative instead of failing silently.

Two words carry distinct meanings in the skill. A connector listed in `.mcp.json` is *available*. A connector that actually responds is *connected*. Confusing the two, the skill says, "destroys trust." Claude is therefore told to test each connector where it can, by calling a simple MCP (Model Context Protocol) tool such as a list or a search, and never to give a check mark on configuration alone.

Each integration is reported in one of three states:

- ✓ means connected and tested.
- ⚪ means configured but not verified. It applies when there is no way to probe the connection, and it comes with a one-line how-to for confirming it in MCP settings.
- ✗ means not found. The report names the manual alternative and explains how to connect.

Box supplies the skill's sample explanation. In Claude Cowork the path is Settings → Connectors → Add → Box → sign in. In Claude Code the user adds the Box MCP to the config or uses `/mcp`. Without Box the user pastes documents, and with it document pulls become automatic. Anyone who sets up a connector later can re-run the check:

```
/commercial-legal:cold-start-interview --check-integrations
```